**How to adjust your environment for Claude Code 2.1.319**

Several changes in Claude Code 2.1.319 are controlled by environment variables or depend on where a setting is made.

**Turn MCP tasks off.** An MCP task is a tool call that an MCP server runs as a task. In the terminal, these now work without feature-flag fetching, which covers Bedrock, Vertex, Foundry, LLM gateways and `DISABLE_TELEMETRY`. To disable them:

```bash
export CLAUDE_CODE_DISABLE_MCP_TASKS=1
claude
```

**Keep the old `/loop` behavior.** A self-paced `/loop` used to schedule a fallback wakeup when a turn finished without rescheduling. It now ends at that point. To get the fallback wakeup back:

```bash
export CLAUDE_CODE_LOOP_KEEPALIVE=1
claude
```

**Move a proxy variable out of settings files.** If the host manages the network, set `CLAUDE_CODE_PROXY_RESOLVES_HOSTS` in the process environment, because settings files can no longer set it there.

**Restore certificate repair.** If you work behind a TLS-inspecting proxy and `ALL_PROXY` is your only proxy variable, the automatic certificate repair no longer runs. Set `HTTPS_PROXY` to the proxy's http:// URL instead.

**Make a choice about auto mode hold.** If you switch off auto mode's server-side check, do it outside the project. From 2.1.319 on, neither a project's settings files nor a plugin can turn the check on again after you have done so.